An administrator runs a Claude Enterprise organization under an arrangement in which prompts are not retained. His developers ask for Claude Fable 5, and he expects the arrangement to carry over.

Claude Fable 5 is a Covered Model, one that Anthropic designated for additional safeguards. The standard policy retains prompts and completions for at least 30 days, so zero data retention (ZDR) is not available in workspaces, Claude Enterprise organizations, or third-party platforms (for example, Azure Subscriptions) where Covered Models can be accessed. Customers eligible for ZDR can keep using prior Claude models under their existing settings and agreements.

A limited-time exception exists: eligible customers receive the option to use ZDR with Fable 5.2, Fable 5.1, and Fable 5 for their own internal business applications, as a transition to Enterprise Frontier Safeguards. Anthropic or the cloud provider contacts eligible organizations, and Anthropic may modify or withdraw the arrangement.